**A guided tour of Claude Code 2.1.118**

Five additions from version 2.1.118 of Claude Code can be tried one after another.

Begin with editing. For vim users, `v` enters visual mode and `V` enters visual-line mode. Both were new in this release, and they support selection, operators and visual feedback.

Move on to appearance. The `/theme` command lets you create named custom themes and switch between them. Anyone who prefers a text editor can hand-edit the JSON files in `~/.claude/themes/`, and a plugin can ship themes of its own through a `themes/` directory.

Now type `/cost`. The relevant tab of `/usage` opens, because this release merged `/cost` and `/stats` into `/usage`. The two older commands were kept as typing shortcuts.

Plugin authors have a further stop. Running `claude plugin tag` creates a release git tag for a plugin, with version validation. For plugin users, `/doctor` and the `/plugin` Errors tab became the places to look when a plugin has not updated: if auto-update skipped it because another plugin imposes a version constraint, the skip appears in both.

The tour ends with hooks. Version 2.1.118 gave them a way to invoke MCP tools directly, declared like this:

```
type: "mcp_tool"
```